**Is diffing the repository list enough to audit Claude Tag Bundles?** *My pipeline compares each Bundle's repos with what it deployed. Anything missing?*

Three things are missing. A Claude Tag Bundle gives Claude access to things such as repositories, and Claude Tag read-only mode (the organization setting that refuses most manual changes) still allows some Bundle changes. Have your pipeline compare all four of these in every Bundle with what it set:

- repositories
- plugins
- credentials
- domains

Even the full comparison catches only some of the Bundle changes that the mode permits, so a clean result doesn't prove that nothing changed. Pipelines like yours call the Claude Tag API, a beta available to Claude Enterprise organizations only.